An infrastructure team uses Managed Agents on Amazon Bedrock to tidy up deployment scripts overnight. Some jobs are trivial renames, and the team wants those to burn fewer tokens.

Effort fits this goal. The parameter governs how many tokens Claude spends on text, tool calls and thinking, and lower effort means fewer and terser tool calls. In Managed Agents, the team sets `effort` on the agent's model object, or in a session's model override.

On Amazon Bedrock, Managed Agents supports effort with these models:

- **Fable:** Claude Fable 5.2, Claude Fable 5.1, Claude Fable 5
- **Mythos:** Claude Mythos 5.2, Claude Mythos 5.1
- **Opus:** Claude Opus 5.6, Claude Opus 5.5, Claude Opus 5, Claude Opus 4.8, Claude Opus 4.7, Claude Opus 4.6, Claude Opus 4.5
- **Sonnet:** Claude Sonnet 5.6, Claude Sonnet 5.5, Claude Sonnet 5, Claude Sonnet 4.6
- **Haiku:** Claude Haiku 5.5